Tidying up before a release, a team lead archived a dozen old Claude Code sessions. One held commits nobody had pushed, and Ravi, the DevOps engineer, was surprised that the automatic save hadn't caught them.

Ravi's runners in the Claude Code self-hosted environment (public beta on Team and Enterprise plans) use `--push-outcome-on-release`, which makes a best-effort push of a session's outcome branches before release. That push can't be counted on when someone archives or deletes the session, or releases its runner from the session's menu.

To cover those cases, Ravi pushes `HEAD` to a rescue branch from a `post-session` hook on the runner. The hook has to push even when nothing is uncommitted. A hook that pushes only after making a snapshot commit would skip a session with a clean working tree, which is exactly the state of one holding finished but unpushed commits.